**Q: I have several scheduled tasks in Claude. Since unified Claude runs things in the cloud, I can shut my laptop and they'll all still run, right?**

Not all of them. After a Claude Enterprise organization moves to unified Claude, which merges chat and Cowork, most scheduled tasks keep running with no changes. Scheduled tasks that use files or tools on your computer are the exception: they need that computer on and the Claude desktop app open. A recurring report built from a file on your laptop falls into that group.

Unified Claude isn't yet available for organizations using zero data retention for Claude Code, the HIPAA-ready configuration, or customer-managed encryption keys.